A former restaurant manager named Tomás built an inventory tool for small kitchens, and a first wave of chefs signed up by word of mouth. He wants to know what his job is now that people are using it. Anthropic's "The Founder's Playbook: Building an AI-Native Startup" calls this point the Launch stage and gives it one goal: turning early traction into a repeatable, sustainable growth engine.

According to the guide, three kinds of work go into that goal. Tomás has to make the product production-ready. Beyond that, he must harden the infrastructure underneath it. Simultaneously, he has to build an actual company around the product. The guide treats these as concurrent, so he cannot finish the technical work and only then turn to the organization. It warns that companies with real traction may still fall apart if the surrounding organization can't keep up.